Mei, a game-engine programmer, opens the prompt that starts bulk translation of her studio's tools and finds square brackets scattered through it. She wonders what to fill in before pasting it.

The brackets in the Claude Code Migration Kit's `prompts/04-translation-kickoff.md` are placeholders, and there are four:

- `[100]` is the batch size.
- `[TODO(port)]` stands for her greppable markers, the TODO/PERF/BUG markers set out in §3 of the rulebook, the migration's document of translation rules.
- `[implementer model]` is the model for agents that translate.
- `[reviewer model]` is the model for agents that review.

Both model values come from the Model plan signed off at the feasibility gate, so Mei copies them from there. One more edit has no brackets: the word "file" should be swapped for whatever her work queue emits. If her queue lists modules or units, she writes "module" or "unit" instead.